An IT developer at an architecture firm built an internal page that lists each member's saved Claude instructions, pulled from the Compliance API's user preferences endpoint. One designer shows up with nothing, although she insists that she saved new instructions yesterday.

The empty result may be expected behavior. As of January 5, 2027, the user preferences endpoint, which is in beta, withholds saved instructions for some members. The change affects some of the members who were part of a domain claim, or who started moving their personal account's data into an organization. These members appear to have no instructions, and that remains so even if they save new ones later. Asking the designer to save her instructions again won't make them appear if she is affected. The developer should avoid treating an empty value from this endpoint as proof that a member has no instructions.